# Worked example: stopping a Message Batch that was sent by mistake

A developer using the Claude API has just submitted a Message Batch, a set of Message creation requests, and notices that the prompts were wrong. The batch is still processing.

**First, the developer finds the batch.** The List Message Batches endpoint returns all batches within the Workspace.

```
GET /v1/messages/batches
```

Because the most recently created batches are returned first, a batch that was just sent appears near the start of the list.

**Next comes the cancellation.** Batches may be canceled any time before processing ends, so the option is still open.

```
POST /v1/messages/batches/{message_batch_id}/cancel
```

**The batch then enters the `canceling` state.** The developer should not assume that all work halts at once. During this state, the system may complete any in-progress, non-interruptible requests before it finalizes the cancellation.

**Afterward, the developer checks what happened.** A call to the Retrieve a Message Batch endpoint returns a response containing a `results_url` field.

```
GET /v1/messages/batches/{message_batch_id}
```

Making a request to `results_url` is how the results of the batch are accessed.

**Finally, the developer sorts the outcomes.** The processing result for a request is a `MessageBatchResult`, which takes one of four forms: `MessageBatchSucceededResult`, `MessageBatchErroredResult`, `MessageBatchCanceledResult` or `MessageBatchExpiredResult`. Since some requests may have been completed during `canceling`, the developer checks the type of each result and does not treat every request as canceled.